# Troubleshooting: Claude Code subagent token totals look too small

**Symptom.** A dashboard adds up `total_tokens` across `claude_code.subagent_completed` OpenTelemetry events, and the result is lower than the token use you expected from subagents.

**Cause.** Claude Code logs this event once a subagent has finished and handed its result back to the conversation that started it. The `total_tokens` attribute on it is not a running sum. It measures one request, the subagent's last API call, and combines that call's input, cache creation, cache read and output tokens. The figure approximates how large the subagent's context was at completion. Earlier requests in the run are not included.

**Fix.** Build token and cost rollups from Claude Code's metrics instead. Take the token counter and the cost counter and filter both to `query_source` `"subagent"`. Keep `claude_code.subagent_completed` for what it measures well, which is tool use and run time grouped by subagent type.

**The metric shows subagent usage with no matching event.** This is expected when agent-based hooks are in use. Their requests fall into the `"subagent"` category of `query_source`, yet they produce no subagent event, so the counters can include usage that the event stream never reflects.

**The model on the event is not the one that answered.** The event names two models. `model` is the one the subagent was resolved to run, and `final_model` is the one that wrote the final response. They diverge after a switch in the middle of the run, such as a fallback. Check `model_swapped`, which reports whether more than one model served the subagent's requests, before attributing a whole run to a single model.